**Troubleshooting Portfolio Reporting with Claude**

**Each stakeholder asks for a different cut of the quarterly review.**
Ask Claude for an interactive artifact, meaning a dashboard that readers can explore, and include drill-down for each holding. Claude artifacts can be shared with other members of your organization, and the interactivity removes the need for multiple static reports.

**The dashboard does not show which position drove the result.**
Name the view in your prompt. Claude Academy's example for portfolio reviews requests a waterfall chart of each position's contribution to total portfolio return.

**Nobody can tell whether the holdings generated alpha.**
Benchmark comparison is the analysis that reveals alpha generation. Weighted returns answer a separate question, namely how the whole portfolio performed across time horizons. The example's portfolio summary displays both: weighted returns per period and performance versus benchmark.

**The review says nothing about execution quality.**
Earnings surprise analysis is what indicates it. In the example dashboard, each position card carries the recent earnings surprise next to total return, consensus rating and forward price-to-earnings (P/E) ratio.

**The review offers no basis for rebalancing.**
Add a valuation assessment, which identifies potential rebalancing candidates. The example dashboard also includes a scatter plot of year-to-date returns against forward P/E ratios to identify value opportunities.

**The prompts get rewritten from scratch every quarter.**
Once a sequence of prompts has produced a good review, save it as a template. Claude Academy gives this advice for recurring financial analyses.